**Student agency**

Student agency is a check in the Rigor (R) bucket of the rubrics that Anthropic's k12-teacher-skills repository uses to benchmark AI-generated K-12 classroom materials. It applies to student-facing materials, which must include at least one open-ended or reflective prompt. Offering only guided or structured practice does not meet it. Student agency is one of the bucket's three specific checks.